A mobile developer glances at a package listing, sees a familiar license label, and marks the library as safe. Her reviewer asks whether anyone opened the terms themselves.

The reviewer's question matches an instruction in the `oss-review` skill, the open source license compliance check in Anthropic's `ip-legal` plugin (repository anthropics/claude-for-legal). The skill tells Claude: "Read the actual license text, not just metadata — LICENSE files can be wrong, package metadata can be stale." Metadata here means the descriptive information attached to a package, such as the label the developer saw.

The instruction names two separate risks. The metadata may be out of date, and the LICENSE file itself may be wrong. When the developer runs `/ip-legal:oss-review` with the package name, Claude is directed to read the license text before sorting the package into a license family.